The `if` field on a Claude Code hook handler filters by tool name and arguments together, using permission rule syntax. (Hooks are user-defined actions that Claude Code runs at set points in its lifecycle.) What the pattern in parentheses is compared against depends on the tool. For `Bash`, `PowerShell` and `Monitor` it is the command; for `Read`, `Edit`, `Write` and `NotebookEdit` it is the file path; for `Grep` and `Glob` it is the call's `pattern` argument. With any other tool, write the tool's full name alone and inspect the input inside your script.

```json
"if": "Bash(git *)"
```